**Q: Isn't `--audit` in the ip-legal portfolio skill basically the same deadline list with a different name?**

No. `/ip-legal:portfolio --audit`, which is Mode 5 of the skill in Anthropic's claude-for-legal repository, is a broader health check that goes beyond the current month's deadlines. It covers six areas: deadline hygiene, registration gaps, use in commerce (for trademarks only), ownership hygiene, the expiration horizon, and unwatched assets. The output is titled "IP PORTFOLIO AUDIT" with the date, and it ends with a numbered list of recommended actions that starts with the highest priority. The deadline list grouped by urgency comes from a different mode, `--report`.

```
/ip-legal:portfolio --audit
```